**Q: What does the `speed` field on a Claude API request do? I spotted it in a colleague's branch.**

It controls fast mode, which makes Claude's output arrive faster at a higher price. The request still runs on the same model, so you pay in dollars and give up no capability.

That property puts fast mode first among the tradeoff levers for latency, meaning the changes that exchange something for seconds. The others, such as a lower effort level, a different model, turning thinking off or limiting the longest task, can cost capability or answers. Before merging the branch, read the Fast Mode documentation for availability, parameters and pricing, then measure the effect on your own workload with an eval, your set of test tasks that checks quality.